Will previously recorded activity events disappear if an organization disables Anthropic's Compliance API? They won't: earlier events are kept. What changes is that new activity goes unrecorded for as long as the API stays off, and recording picks up again only at the moment it's re-enabled. This behavior describes the Activity Feed, the Compliance API feature served at `GET /v1/compliance/activities`.